**Persistent or session-bound refresh tokens in SMART on FHIR**

A SMART on FHIR app that wants a refresh token chooses between two kinds through the scope it requests. For a session-bound token, it asks for `online_access`. For a persistent token, it asks for `offline_access`. In either case the value arrives in the `refresh_token` field of the token response, according to `smart-auth.md` in the fhir-developer skill of Anthropic's Claude for Healthcare plugin.